Every agent in the Claude Managed Agents beta needs a label that people can read and a Claude model to run on, so `name` and `model` are the only required fields. To record the agent's purpose, fill in `description`. To attach key-value pairs of your choosing for tracking, use `metadata`. Behavior and capabilities are configured through five more fields: `system`, `tools`, `mcp_servers`, `skills` and `multiagent`.